**General error codes in the Zoom Video SDK for Windows**

Anthropic's knowledge-work-plugins repository on GitHub contains a partner-built Zoom plugin (`partner-built/zoom-plugin`), a Claude plugin for planning, building and debugging Zoom integrations. Inside its video-sdk skill is a file titled "Common Issues", a quick diagnostic guide for problems with the Zoom Video SDK on Windows. The guide lists the values of `ZoomVideoSDKErrors`, the SDK's set of result codes, and pairs most of them with a remedy.

Code 0, Success, means that the operation succeeded. Code 1, Wrong_Usage, means that an API was called incorrectly, and the remedy is to check the API documentation. Code 2, Internal_Error, is an SDK internal error that often occurs because video is not ready yet. Code 3, Uninitialize, means that the SDK was not initialized, so the app must call `initialize()` first.

The next four codes concern memory, modules and arguments. Memory_Error (4) reports a failed memory allocation and calls for a check of system resources. Load_Module_Error (5) reports that a DLL failed to load, so the developer should confirm that the DLLs are present. UnLoad_Module_Error (6) reports a DLL that failed to unload, and the guide lists no fix for it. Invalid_Parameter (7) points to a bad parameter, and the guide says to check for NULL pointers and to check HWNDs, the handles that identify windows.

Call_Too_Frequently (8) means that an API was called too often and is fixed by adding `Sleep(200)` between calls. No_Impl (9) marks a feature that is not implemented, and no fix is listed for it. Dont_Support_Feature (10) marks an unsupported feature and calls for checking the SDK version. The numbering then jumps to 100, Unknown, for which the advice is to check the logs.